A DevOps contractor supports three teams: one runs headless build agents, one keeps its agent skills in a custom folder, and one only needs the skill files refreshed. A single full setup suits none of them. The `quickdesign init` command of the QuickDesign CLI (`@quickdesign/cli`), which normally runs a doctor check for ffmpeg, installs the Claude Code skill and logs in, takes flags to adjust each part:

```bash
quickdesign init --skill-only          # just install the skill
quickdesign init --no-skill            # skip skill, just doctor + login
quickdesign init --no-auth             # CI / scripted setups
quickdesign init --no-doctor           # skip ffmpeg check
quickdesign init --force               # overwrite existing skill files
quickdesign init --skill-dir ~/my/skills/quickdesign   # custom target
```

The build agents get `--no-auth`, the custom-folder team gets `--skill-dir`, and the refresh uses `--skill-only --force`, because existing skill files are otherwise left untouched.